**Seeing Claude's raw URL ahead of the driver**

To look at an address in the exact form Claude wrote it, before your `navigate` code touches the browser, hand a function to the driver's constructor. The beta browser toolset in Anthropic's SDKs calls this a URL policy. In TypeScript, with `MyBrowser` extending `BetaAbstractBrowserToolset20260801` and `backend` as your browser wrapper:

```typescript
const browser = new MyBrowser(backend, { urlPolicy });
```

That function is declared `function urlPolicy(ctx: BetaURLContext, url: string): void`. Python's counterpart is `def url_policy(context: BetaURLContext, url: str) -> None`, supplied through `MyBrowser(backend, url_policy=url_policy)`.